A procurement lead at an investment bank gets a request from the deal team for a finance research tool powered by Claude. The bank has already made a spending commitment to Anthropic, and she wants to know whether that commitment can count toward the new purchase.

The tool is Rogo, a finance research platform, and it can. Rogo is available through the Claude Marketplace, and its listing explains how to buy it: "If you have an existing Anthropic commitment, you can apply it here." Because her bank meets that condition, it can apply its existing Anthropic commitment to buying Rogo. The next step the listing gives is to get in touch: "Contact our team to find the right path for your organization."